Shahboz Ibragimov, who built the Nakama agent fleet on Claude Managed Agents at Anthropic Japan, advises other builders that a detailed prompt isn't needed every time: "Describe the job once, let Claude draft, fix the draft, and let it keep the fix." He also holds that the shared knowledge base matters more than the prompt, since Claude takes its context from saved corrections and past interactions instead of from a longer prompt. Getting the drafts to sound like him took a few hundred cheap rounds of drafting, fixing and saving.